Ideas now pour in quickly at a travel company, but an engineering manager suspects that many are discarded or rewritten later. Speed alone does not tell him whether the write-ups are any good.

The lagging indicator in Anthropic's AI-native SDLC playbook, a measure that shows results after the fact, is the survival rate. It is the share of intent.md files, the Markdown proto-specs written with Claude, that the product owner accepts into Stage 2: Design rather than closes. Acceptance is recorded as the merge of the file, and rejection as the closed review. If 20 files were decided and 15 were merged, the survival rate is 75 percent.

A second count accompanies it: the number of changes made to an intent.md after the first spec.md commit for the same change. The manager tracks both figures to test his suspicion.